**What comes back from retrieving a deployment**

When a request to `GET /v1/deployments/{deployment_id}` on the Claude API succeeds, the body describes the one deployment whose ID was in the path. That call is Get Deployment, part of the Managed Agents beta, where a deployment ties an agent to everything required for autonomous runs. The example response shows fields such as `id`, `agent`, `schedule` and `status`. The name of this return type is `BetaManagedAgentsDeployment`.